Before approving a prompt change, the product lead of a coding assistant asks what it will buy and what it will cost. The assistant runs Claude Fable 5.2 at `medium` effort and too often quits mid-task.

The change is Anthropic's "Finishing work" system prompt text, which tells the model to keep going while it still owes work. Anthropic measured a version of it by replaying recorded sessions from an agentic coding product on Claude Fable 5.2 at `medium`. About half as many sessions ended with unfinished work that could have been continued. Output tokens went up by about 30 percent.

The gain wasn't even across kinds of stop. Most endings that ask permission or offer to continue disappeared. Endings in which the model lists what remains and then stops were not removed, so the lead should still expect to see those.